Customers who apply to Anthropic form a separate case within Enterprise Frontier Safeguards (EFS) for customer traffic, which is in beta. The case arises only when Anthropic has told a company serving Claude that its customers apply directly. Every such customer holds their own key and their own bucket, the place where safety data is stored. The company doesn't verify eligibility, and it doesn't mark the customers' user profiles, the API records that tell each customer's requests apart.